Workloads at a snow-plowing dispatch company already identify themselves with SPIFFE. Even so, the draft plan for linking Claude to the private route server has an engineer copying a token and certificate onto the host by hand.

There is a better fit. Setting up an MCP tunnel on Claude Platform (research preview; it connects a workspace to private Model Context Protocol servers) offers two authentication choices. Programmatic access through Workload Identity Federation is the recommended one, and it is the choice when the organization has an OIDC identity provider such as a Kubernetes cluster, cloud IAM, or SPIFFE. The stack then mints short-lived API tokens, fetches the tunnel token, and generates and registers a CA certificate automatically. It requires permission to manage federation rules, a registered OIDC issuer, and a federation rule with the `workspace:manage_tunnels` scope.

Manual credentials suit organizations without such a provider, and testing.